Personal connectors in Claude Tag (beta) are the requesting user's own connected tools. Anthropic's September 24, 2026 changelog entry gives three examples: the user's calendar, the user's drive, and the user's accounts in the CRM. Claude Tag can use them for a request that this user makes in a Slack channel. Access is limited to the owner; in Anthropic's words, "Nobody else can use them."